A financial-modeling assistant on self-hosted Claude Managed Agents can't start or resume any sandbox. The dispatcher, which assigns sandbox pods to sessions, logs `failed to convert object version`. The GKE cluster reached 1.37.2-gke.1325000 before the move to Agent Sandbox `v1beta1` was complete, and it lists both API versions.

A resource type still records `v1alpha1` as stored. The fix could make all objects of a type unreadable, so ask Google Cloud support first unless every object was already patched on 1.36.3-gke.1767000 or a later 1.36 version. Then patch the four CRDs:

```bash
for crd in sandboxes.agents.x-k8s.io sandboxclaims.extensions.agents.x-k8s.io \
  sandboxtemplates.extensions.agents.x-k8s.io sandboxwarmpools.extensions.agents.x-k8s.io; do
  kubectl patch crd "$crd" --subresource=status \
    --type=merge -p '{"status":{"storedVersions":["v1beta1"]}}'
done
```

Repeat `kubectl api-versions | grep agents.x-k8s.io` until `v1beta1` stands alone. Finally, reinstall the sandbox chart for environments still on `v1alpha1`, and update owner references for the rest.